"It failed once, so I retried, and it failed again. Do I keep looping?" asks a developer whose library cataloguing tool builds JSON book records with Claude Opus 5.6 and web search.

The failure is `stop_reason: "schema_enforcement_failed"`, which Claude Opus 5.6 and Claude Sonnet 5.6 return when structured output never matches the JSON schema. Discard that response first. Sending the request again can succeed; if the request was on a message thread, send it as a new thread. Server tools, such as the web search here, can run again on that second attempt.

A second failure calls for inspection. Check that the prompt and the schema ask for the same keys and values. In this tool the prompt requested `writer` and a free-text genre, while the schema required `author` and an `enum` of genres, so the two needed aligning.